Unified Claude, the Claude Enterprise experience that merges chat and Cowork, preserves a user's existing setup. Connectors, skills and plugins carry over, although some local tools need the Claude desktop app open on the computer. Most scheduled tasks keep running with no changes. A scheduled task that uses files or tools on a computer has two requirements: that computer must be on, and the Claude desktop app must be open.